Returning to a half-finished task doesn't require briefing Claude Code from scratch, because each conversation is stored locally. From the directory you were working in, the `--continue` flag picks up the latest session held there:

```bash
claude --continue
```

Seeing the message `No conversation found to continue`, followed by an exit, means that no session exists yet for the directory you ran the command in.